When outbound Claude API calls from a Python application have to pass through a proxy, the setting belongs on the HTTP client that the Anthropic Python SDK uses. Import `DefaultHttpxClient` alongside `Anthropic`, give it the address through its `proxy` argument, and pass it as `http_client`. Adding a `transport` argument to the same `DefaultHttpxClient` won't combine the two, because the proxy carries the requests and the transport is left unused.

```python
from anthropic import Anthropic, DefaultHttpxClient

proxied = DefaultHttpxClient(proxy="http://my.test.proxy.example.com")
client = Anthropic(http_client=proxied)
```